The finance spreadsheet at Lukas's architecture firm says "500" next to an employee's name, meaning five hundred dollars a month. Lukas is about to copy that cell, as a bare number, into the request that grants the employee's plea for a higher cap.

Two things need changing first. In the JSON body of the Claude API's Approve Spend Limit Increase Request endpoint (beta), `amount` is a string, and it counts minor currency units, which are cents for an organization billed in USD. It must be a non-negative integer written as a decimal string. Five hundred dollars therefore becomes `"50000"`, in quotes:

```json
{"amount": "50000", "period": "monthly"}
```

Sent to `POST /v1/organizations/spend_limit_increase_requests/{spend_limit_increase_request_id}/approve`, this body sets a monthly per-user limit of $500.00. The string `"500"` would mean only $5.00. `period` is optional and accepts `"daily"`, `"weekly"` or `"monthly"`.